Three weeks into a rebrand, account director Callum added the client's code to his team's Claude project. An hour later, the code showed nothing. The next day it still lacked the first three weeks of work.

Both results match how project tags, in beta on Claude Enterprise plans, count spend. A tag attaches a code like `CC-1042` to a project, and spend only counts toward it once it takes effect, which takes about two hours. Usage during that window may stay under the previous tag or no tag, and earlier spend in the project doesn't count toward the new one.

Swapping codes later won't move history either. Changing a tag doesn't change past spend, since usage stays under whatever tag the project had at the time. For the next engagement, Callum should add the tag before work starts, allowing for those two hours.